The rule of thumb for an agent's tool surface on the Claude API, meaning the set of tools offered to Claude, has two steps. Start with bash for breadth, since a bash tool can perform almost any action. Then promote an action to a dedicated tool when you need to gate, render, audit or parallelize it.